**`'single'`, `'round'`, `'double'`, and `'bold'` borders**

These four names are values of `borderStyle`, the prop that puts a border around a `Box` element in a Claude Code mod, a plugin whose `ui.render` hook returns element trees. In the terminal they draw as follows, with the top edge shown:

- `'single'`: thin lines with square corners, `┌──┐`
- `'round'`: thin lines with rounded corners, `╭──╮`
- `'double'`: double lines, `╔══╗`
- `'bold'`: thick lines, `┏━━┓`

```js
borderStyle: 'single'
```